# How to get access to Enterprise Frontier Safeguards

Enterprise Frontier Safeguards (EFS) is a beta offering of Zero Data Retention (ZDR) for eligible organizations using Claude's most capable models. These steps obtain it for your organization's own use.

## Before you start

Check whether your organization processes protected health information (PHI). On Claude Platform, accepting the terms grants EFS only to organizations that don't process PHI, and holding a Business Associate Agreement (BAA) with Anthropic makes no difference to that rule. With a BAA, EFS is not currently available on Amazon Bedrock or on Claude Models on Google Cloud (Google managed).

A company holding both a BAA and Legacy ZDR should use EFS in a new organization. It should not confirm that the current organization is free of PHI, whether in the Verification Portal or through the account team.

## Steps

1. Open the Programs page in the Claude Console at `platform.claude.com/settings/programs`. If **Enterprise Frontier Safeguards** isn't shown, apply for it.
2. Wait for Anthropic to confirm that your organization is eligible. An Organization Admin then accepts the terms from the same Programs page.
3. Follow the EFS setup guide for your platform.

## Access on cloud platforms

The route differs on two platforms. For Claude Models on Google Cloud (Google managed), access comes through your Anthropic account team. For Amazon Bedrock, it comes through AWS.

## What to budget

Anthropic charges nothing for EFS, and API pricing, rate limits and model behavior stay the same. The cost to plan for is your storage bucket: your cloud provider bills it as usual, including reads, writes and data egress.